**Method and path of Delete project document**

The Delete project document endpoint of the Claude API's Compliance API uses the HTTP method DELETE. Its path is `/v1/compliance/apps/projects/documents/{document_id}`, served from `https://api.anthropic.com`. The placeholder `{document_id}` is replaced with the ID of the project document to remove, as in this request line:

```
DELETE https://api.anthropic.com/v1/compliance/apps/projects/documents/claude_proj_doc_abc123
```

Calling it hard-deletes the document, and that deletion is permanent.